**Two routes to the self-hosted Claude Managed Agents download**

Whether your organization already has access decides your first step toward self-hosting Claude Managed Agents. If it doesn't, ask your Anthropic account team for access to the download. If you belong to a Claude Console organization that does, sign in to the Claude Console and switch to that organization. An agent such as Claude Code that performs the setup for you can't fetch the file, because only the person can download it. The download is the release archive, a `.tar.gz` file.